**Q: I'm new to hooks. Does WorktreeCreate only run if I launch Claude Code with the worktree flag, or are there other triggers?**

There are several. WorktreeCreate runs when Claude Code creates a worktree, meaning an isolated working copy, in cases such as these:

* You start a session with `claude --worktree`.
* Claude creates one mid-session and switches into it with the `EnterWorktree` tool.
* A subagent uses `isolation: "worktree"`.
* A workflow runs an agent in its own worktree.
* Claude Code isolates a background session in its own worktree.
* `claude remote-control` in `worktree` mode starts a session in its own worktree.

Two exceptions apply. The hook doesn't run for `git worktree add` issued through Bash, and a plugin's hook doesn't run for the worktree created when you launch with both `--worktree` and `--tmux`.